A team coordinator at a consultancy asked for a weekly report of "unlabelled" claude.ai conversations so she could nudge people to label them. The developer counted every chat whose labels came back blank, and staff complained that the list was wrong.

The report draws on the `tags` field from the Compliance API's List chats endpoint, `GET /v1/compliance/apps/chats`. That field maps each tag key's text to its value's text, for tags set on the chat itself. A project's tags aren't included. The map is empty in four cases: the chat has no tags, `deleted_at` (the deletion timestamp) is set, the chat is currently in a project, or its tags aren't served.

An empty `{}` therefore doesn't always mean untagged. The developer can exclude chats with `deleted_at` or `project_id` set, though the unserved case can still remain.